# Code Review: Compaction Settings for a Ticket-Queue Agent

**Change under review.** A support agent built on `tool_runner` in the Anthropic Python SDK works through a queue of tickets. The change enables SDK-based compaction, which replaces the conversation history with a summary once token usage passes a threshold.

```python
compaction_control={
    "enabled": True,
    "context_token_threshold": 5000,
}
```

**Comment 1: confirm the model.** A Claude Cookbook tutorial dated November 24, 2025 recommends server-side compaction for Opus 4.6. If this agent runs on Opus 4.6, prefer that. SDK-based compaction is the useful route for an older model, or when summaries should come from a different, cheaper model.

**Comment 2: the low threshold has a sound reason.** `context_token_threshold` sets the token count that triggers compaction, and 5k works well for ticket processing. Each ticket produces substantial tool results, yet the tickets are independent. Once one ticket is resolved, its detailed knowledge base searches are of no use for the next one.

**Comment 3: test the number before merging.** The tutorial chose 5,000 for demonstration. Please run the queue with a few different values. Avoid going too low, since the summary alone could then be large enough to trigger a further compaction.

**Comment 4: consider a cheaper summarizer.** The `model` key lets a faster or cheaper model generate the summaries:

```python
compaction_control={
    "enabled": True,
    "context_token_threshold": 5000,
    "model": "claude-haiku-4-5",
}
```

The project also needs Anthropic SDK 0.74.1 or later, so check the pinned version.